Users of Aisha's data-import tool keep reporting that it has frozen. It hasn't: the job, which runs on her Model Context Protocol (MCP) server, simply takes several minutes and says nothing until it finishes. Some people cancel and start over, assuming it crashed.

MCP servers can give real-time feedback on long-running operations, which is what Aisha's tool lacks. The implementation uses three pieces: context objects, logging callbacks, and progress reporting. With them in place, her server can report what it is doing and how far along it is while the import is still running. Progress notifications of this kind improve the user experience, because people see activity during the wait. Claude Academy teaches how to implement this feedback in the "Core MCP features" part of its course "Model Context Protocol: Advanced topics".